New logins to a Claude Enterprise or Console organization can keep failing after a PingOne or PingFederate email mapping is corrected and fully synced, because wrong-email seats left from the mismatch may fill every contracted seat. These leftovers are called ghost accounts, and deprovisioning them is a request to Claude's Support team. The same goes for free personal accounts that users opened inadvertently while organization creation was unrestricted. Plan for re-inviting or re-provisioning affected people after the ghost accounts are removed.